**Scheduled jobs kick off sessions on our self-hosted Claude Managed Agents server with no human involved. What spending control do they need on 0.20.0, and how do I write the amount?**

Give every one of those sessions a session budget. Version 0.20.0 let turns that call sandbox tools or custom tools run on past 500 model replies, with no limit, so an unattended turn has no reply count to stop it.

Watch the unit when you set the budget: the amount is in cents. A value of "500" is $5, and a $20 budget is written "2000". If you enter a dollar figure by mistake, the session gets a budget one hundred times smaller than you meant.